For a Claude Enterprise member's interactive sessions to skip the organization's AI security server, two conditions must both hold: the member is set to **Custom roles**, and the member is assigned a role that has been excluded. The excluded role has to be a custom one created by the organization, since built-in roles can't be picked. Editing the list takes identity management permission. These are the rules for exclusions in Inference hooks, configured under **Who is inspected** with **Limit by role** turned on.